`messages.N.output_config: Extra inputs are not permitted` is a 400 error that Amazon Bedrock's InvokeModel API can return for a Claude request that uses per-message effort, the beta in which a `role: "system"` message sets `output_config.effort`. In the error text, `N` stands for the index of that `system` message within `messages`. Two causes are worth checking: the `mid-conversation-output-config-2026-07-01` beta was not sent, or the model does not support per-message effort on `bedrock-runtime`.